Reusing an existing `MessageCreateParams` object inside a Claude message batch doesn't work in the Anthropic Java SDK, because the batch request builder's `params(...)` method takes a different type. The familiar calls transfer: `.model()`, `.maxTokens()`, `.addUserMessage()` and `.addTool()` exist on the batch-specific builder too.

```java
BatchCreateParams.Request.Params params = BatchCreateParams.Request.Params.builder()
    .model("claude-opus-5-6")
    .maxTokens(16000L)
    .addUserMessage("Explain how tides work")
    .build();
```

The class that the Message Batches API request needs is `BatchCreateParams.Request.Params`.